Gym members type notes like "3 sets of squats, felt heavy" into a fitness app, and Claude converts them into records for the progress chart. Around that call the developer has piled up regular expressions and retries to catch missing fields and stray sentences.

Structured outputs replace that scaffolding. This Claude Messages API feature makes the response follow a JSON schema that the developer supplies, so the JSON is guaranteed to validate. A system prompt asking for JSON doesn't even guarantee how the reply starts. The request setting involved is `output_config.format`.

An `enum` in the schema can restrict a field such as exercise category to fixed options, apart from capitalization on Claude 5.5 and earlier models. One combination to avoid: on Claude 4.5 and earlier models, setting `output_config.format` together with a prefill (a final `assistant` message for Claude to continue) returns a 400 error.